Two settings, two calls: extended thinking and effort are configured apart on a Claude API request built in Rust. Accepted values vary by model, so check them for the model in use. With the beta `anthropic` crate, adaptive thinking is a `ThinkingConfigAdaptive::new()` value and high effort is `EffortLevel::High` wrapped in an `OutputConfig`. On `MessageCreateParams`, the first goes to `.thinking(...)` and the second to `.output_config(...)`.

```rust
use anthropic::types::messages::{EffortLevel, OutputConfig, ThinkingConfigAdaptive};

let thinking = ThinkingConfigAdaptive::new();
let output = OutputConfig::new().effort(EffortLevel::High);
let params = params.thinking(thinking).output_config(output);
```